A birdwatching app fills its species pages from a finished bulk Claude job. Its loader grabs the first piece of each reply's content and treats that piece as the description, without checking what kind of content it is.

A succeeded result from the Message Batches API holds a message whose `content` is a list of blocks, each with a `type`. In the Anthropic Python SDK, the way to get the answer is to select by type instead of by position:

```python
for result in client.messages.batches.results(batch.id):
    if result.result.type == "succeeded":
        msg = result.result.message
        text = next((b.text for b in msg.content if b.type == "text"), "")
```

The `next()` expression returns the text of the first block whose `type` is `"text"`, wherever it sits in the list. When the message has no text block, the result is the empty string `""`, which the app can test for before publishing a blank page.